The Claude Certification Program is Anthropic's set of role-based credentials for the people who put Claude to work for customers. On July 23, 2026, Anthropic announced that it was expanding the program with three new certifications: Claude Certified Associate: Foundations, Claude Certified Developer: Foundations and Claude Certified Architect: Professional. They joined the existing Claude Certified Architect: Foundations, which brought the total to four credentials meant to span the full team a customer needs to deploy AI.